For a used-bicycle marketplace, a developer drafted a cost model of a valuation agent that makes about six lookups per listing. The draft counts Claude's reasoning once, as output, and stops there. That leaves something out.

On a supported model such as Claude Opus 5.5, the Messages API has interleaved thinking on by default: Claude can think after a tool result and before its next call. Every such round is charged in two ways. It is billed as output first. After that, it is billed as input for the rest of the turn.

So reasoning that follows the first lookup counts as output once and then as input while the turn continues. The cost model needs both entries. Asking for more reflection, by raising effort or adding a system prompt line, adds rounds billed in this same way.